Two situations keep an event like `step_up_authentication_succeeded` out of an organization's view in the Compliance API Activity Feed. In the first, the member's email domain is not one the parent organization has verified, and for an unverifiable domain such as `gmail.com` the event is not recorded. In the second, the organization has no parent organization. Both limits apply to account-level activities, the entries that belong to a member's account instead of one organization.